Replacing a stored credential from inside a sandbox can leave you with neither the old one nor the new one. The removal call may succeed, making the old credential unavailable for any further use, while the call that saves its successor fails. For this reason, code in a Claude Managed Agents (beta) `limited` sandbox should never archive or delete a vault or vault credential in order to replace it.